A developer on a sales operations team has a two-part request. His system should be notified when things happen in Zoom, and a second tool should receive the spoken words of a call while it is still going on.

For Claude's partner-built Zoom plugin in the anthropics/knowledge-work-plugins repository, these needs fall under two entries of the routing list in "Interview Answer: Routing with zoom-general":

- Event delivery -> `zoom-webhooks` or `zoom-websockets`
- Live media/transcripts -> `zoom-rtms`

Being notified of things that happen is event delivery, and the list names two possible skills for it, `zoom-webhooks` or `zoom-websockets`. Receiving the words of a call in progress is a live transcript, which goes to `zoom-rtms`, the same skill that handles live media. The `zoom-general` skill makes this assignment after it classifies the query by product intent, platform and integration pattern.